A claude.ai login is needed for the built-in Artifact tool, and that tool is a requirement for publishing this kind of project status page. Users with GitHub-based projects are advised to have the `gh` CLI too, but it is not mandatory. These are the prerequisites of Project Artifact, a plugin in the Claude plugin marketplace.